**Forced tool use with adaptive thinking**

Forced tool use in the Claude API means setting `tool_choice` to `any` or `tool`. It works together with adaptive thinking, with one effect on the output: the response starts with the tool call and contains no thinking block. The combination is available only on models that support forced tool use. Models that lack this support reject a forced `tool_choice` on every request.